**Telling a task handle from a standard MCP result**

Two shapes can come back from a Model Context Protocol request that is eligible for task augmentation: the usual result, or a `CreateTaskResult` to poll. The value `"task"` marks the second shape. Servers MUST put it on every `CreateTaskResult` and MUST NOT put it on anything else. The Tasks extension (SEP-2663, created 2026-04-27) contributes that value to this TypeScript union:

```typescript
type ResultType = "complete" | "input_required" | "task" | string;
```

The field that holds it is `resultType`, which SEP-2322 introduced. SEP-2663 records the accepted design, and later changes appear in the current specification.